Ravi, who automates paperwork for a continuing-education provider, wants to log how long each learner stayed in a Zoom class. His question is when his script should ask for those numbers.

The Reports pattern in the Zoom plugin's guide "Retrieve Meeting Details and Subscribe to Events" says to wait for the meeting to end before getting reports, because the Reports API only provides historical data after that point. The sample's comment names the typical ways to wait: poll, or wait for the `meeting.ended` webhook.

After that, the sample fetches the participant list and reads each person's `name` and `duration`:

```javascript
const participants = await getParticipantsList(meetingId);
console.log(`Total participants: ${participants.length}`);

participants.forEach(p => {
  console.log(`- ${p.name}: ${p.duration} minutes`);
});
```

`getParticipantsList` is the sample's helper that calls `https://api.zoom.us/v2/report/meetings/${meetingId}/participants` with a Bearer token and returns `response.data.participants`.